A parcel-tracking chatbot written in C# calls a courier's web service, and when the courier is down the developer wants to record the outage and hand Claude a clear sentence about it. The bot uses the tool runner in the Claude API's C# SDK, a beta helper that runs tools when Claude calls them and sends back the results.

The C# runner has no hook for inspecting a result before Claude receives it, so the work happens inside the tool. Catch the failure in the `Run` delegate of the `BetaRunnableTool` and throw `BetaToolError`:

```csharp
catch (HttpRequestException ex)
{
    // Log here, before Claude sees the failure.
    throw new BetaToolError($"Courier service unavailable: {ex.Message}");
}
```

The runner converts that exception into a `tool_result` block with `is_error: true` and the content supplied. The same catch block is the place to log, because the C# SDK does not log failed tools.